**Is the choice between our bucket and the customer's bucket in EFS only about where the data lives?**

It reaches further than storage. In Enterprise Frontier Safeguards (EFS) for customer traffic (beta), the bucket receives Sealed Safety Data, which is encrypted copies of prompts and responses, along with related metadata. An optional customer-managed key encrypts the workspace's data.

Deciding who holds the key and bucket settles two more things. One is who is affected when the key or the bucket fails. The other is whether a customer might see parts of your prompts. The bucket holder's team also reviews the Safety Cases that Anthropic may open. Anthropic's recommendation is that you hold both unless a customer needs their own bucket and key.